To wait for Zoom Windows Meeting SDK authentication without hanging forever, an app can keep processing Windows messages while tracking elapsed time. Messages are drained with `PeekMessage(&msg, NULL, 0, 0, PM_REMOVE)`, `TranslateMessage` and `DispatchMessage`, with a 100 ms sleep between passes, until authentication succeeds or exit is requested. Progress appears at 5-second intervals, and hitting the limit (default 30 seconds) yields false:

```cpp
if (elapsed > lastProgressSeconds && elapsed % 5 == 0) {
    std::cout << "Still waiting... (" << elapsed << "s)" << std::endl;
    lastProgressSeconds = elapsed;
}
if (elapsed >= timeoutSeconds) {
    return false;
}
```

The Zoom plugin for Claude (`anthropics/knowledge-work-plugins`) names this example `WaitForAuthenticationWithProgress`.